# Finding your way around Claude Docs by keyboard

Claude Docs is included in the Free, Pro, Max, Ultra, Team, and Enterprise plans. On every plan except Enterprise it is already on by default. Enterprise plans get it on by default on October 15, 2026, and before that date an owner can enable it in Organization settings > Artifacts.

A new user only needs to memorize one shortcut at first, the one that displays all the others. With focus anywhere inside a doc, Cmd+/ on Mac or Ctrl+/ on Windows opens the built-in keyboard shortcuts list. The ? key is listed as a second way to open it. Focus here means the place on the page that currently receives your key presses.

Three navigation moves work anywhere in a doc:

- **Escape** takes you out of the text.
- **Tab** or **Shift+Tab** moves between the doc's title and its body.
- **F6, Cmd+F6, or Option+F10** on Mac (**F6, Ctrl+F6, or Alt+F10** on Windows) moves to the formatting toolbar, or to the actions that belong to the block holding the cursor.

Adding content relies on three typed characters, which are the same on Mac and Windows. A slash (/) inserts a block, for example a table, code block, checklist, or date. The at sign (@) makes a mention, which can point to a person, a date, another doc, or a doc tab. "Doc tab" is the name for one of a doc's own tabs, chosen to avoid confusion with the Tab key. A colon (:) inserts an emoji by its name.